**`<claude-code-hint />` from a Go CLI**

The `<claude-code-hint />` tag is the stderr line that makes Claude Code offer an official-marketplace plugin to the user. A Go CLI confirms that `CLAUDECODE`, set by Claude Code in the commands it runs, is non-empty, then passes the tag as a raw string to `fmt.Fprintln`:

```go
if os.Getenv("CLAUDECODE") != "" {
    fmt.Fprintln(os.Stderr,
        `<claude-code-hint v="1" type="plugin" value="example-cli@claude-plugins-official" />`)
}
```

Change `example-cli` to the plugin's name in the official marketplace.